**Q: Jobs on my runner can't last 60 minutes. Is lowering my HTTP client's timeout the way to make Claude pause earlier?**

Change the server timeout instead. With Resumable Messages (Claude API beta, header `resumption-2026-10-08`), the server timeout is one of the points where the API can pause a turn and return a resumption token. When a request can't run for 60 minutes, shorten the server timeout so that the turn pauses sooner, then continue it in a later request by sending the token back.

The client timeout has a different job. If your client limits the time of a whole request, set that limit to the server timeout or higher, so that the client waits for the response. A short response might not get a resumption token.